A car rental branch has `claude-opus-5-6` operate its old desktop reservation program and a toll operator's website. The developer reuses a helper that launches all of a turn's requests at once and answers abandoned ones with "skipped, sorry." Text ends up typed before the right field is selected.

Parallel tool use on the Claude API normally lets the developer choose the execution order, but the computer use tool and the browser use tool are stricter. When Claude returns several of their member tool calls in one turn, that group is called a batch action. The code runs those calls sequentially, in the order they appear, and stops at the first failure.

The remaining calls are skipped, but each still receives a `tool_result` in the next user message. Its wording is not free-form: each of the two tools defines the exact text to return for skipped calls.